The ux-copy skill belongs to the Design plugin in Anthropic's GitHub repository anthropics/knowledge-work-plugins, where it is defined in design/skills/ux-copy/SKILL.md. Its job is to write or review UX copy, the wording inside a product's interface, for any interface context. That includes microcopy, error messages, empty states and calls to action (CTAs). A user runs it as a slash command and passes either a description of the context or the copy to be reviewed:

```
/ux-copy <context or copy to review>
```